Marta has run her team's queues for years and performs certain checks without thinking. She suspects that a playbook drafted from old threads will miss them.

The fictional web-shop example in Anthropic's On-Call Kit shows the shadow period, when Claude's diagnoses go to a review channel, catching this kind of gap. Week 1 brought 11 alerts, 9 helpful diagnoses and 2 misses. Both misses were webhook-lag cases where the reference lacked a check that humans always ran from muscle memory: queue-consumer restarts. The playbook was amended by PR, adding one row to the correlation table with provenance `seen 2×`.

Week 2 had 8 alerts and 8 helpful diagnoses. Shadow exited, and the alert-watch routine was repointed at the live threads. The fictional team still chose to keep paging human for another month.